# Walkthrough: starting a Claude browser task from a phone

Marco's company is on a Claude Team plan with both browsers turned on: the built-in browser in Claude Desktop and the Claude in Chrome extension. He wants to begin a web task from his phone while away from his desk.

**Before leaving.** Marco sets the built-in browser as the one Claude opens first. He opens **Settings > Capabilities**, finds **Where Claude works**, and chooses **Built-in browser** under **Preferred browser**; the other option there is **Chrome (Claude in Chrome)**. A colleague who lacks that section would look in **Settings > General** under **Tasks**, and one whose message box shows **Chat** and **Cowork** would use **Settings > Cowork**. Marco leaves Claude Desktop open and online on his Mac.

**On the phone.** Browser tasks can start from the web or a phone as well as from the desktop app. Because his desktop app is online, the built-in browser is available to him on mobile.

**At a login page.** The site requires an account, and Claude may ask Marco to enter his details in the secure sign-in form. Both browsers use this form, including on single sign-on pages and in scheduled tasks. It is designed to keep his password out of the conversation with Claude, but it doesn't remove every risk. For tasks started on claude.ai or in the Claude app, the form needs Claude Desktop on macOS or Windows, and his Mac meets that condition. Some organizations don't have the form at all.